**Do I need a null check on `execution_identity` for a Managed Agents thread's agent? We never configured any principal.**

Not when the thread's `agent` has `type: "agent"`. In the Claude API's beta Managed Agents sessions, `execution_identity` on that object is always present. It holds the execution principal, snapshotted from the agent at session creation. When runs carry no customer-named principal, which is your case, the value is:

```json
{"type": "service_account"}
```

Note the timing: the agent definition on the thread is a snapshot from thread creation, while `execution_identity` was captured when the session was created. You can see the field under `agent` in the thread object returned by the Archive Session Thread endpoint.